**Why your text did or didn't come back after an interrupt**

After you interrupt a prompt check in Claude Code, terminal-typed text normally reappears in the prompt input, the prompt doesn't reach Claude, and a fresh check happens on resend. Sometimes a block message shows up instead and the input stays empty of your text. That means a hook blocked the prompt at the same moment as your interruption, and the prompt remains blocked. Both outcomes come from pressing `Esc` or interrupting the session while `UserPromptSubmit` hooks are running.